Partway through an MCP (Model Context Protocol) task, the party executing it may need something from the other side and send a request of its own, with elicitation and sampling as examples. SEP-1686, the 2025-10-20 proposal kept as history of the `2025-11-25` specification's experimental tasks feature, places two obligations on that party. The new request has to carry the task's ID in its metadata:

```json
"_meta": {"modelcontextprotocol.io/related-task": {"taskId": "<id>"}}
```

The task also has to be moved to the status that signals it is waiting on the requestor, which is `input_required`.